**Q: Is `thinking: {type: "disabled"}` safe to leave in when we move from Claude Opus 4.8 to Claude Fable 5.2?**

It isn't. Claude Opus 4.8 accepts that setting, as does Claude Opus 4.7, which is why it has caused no trouble so far. Claude Fable 5.2 answers it with a 400 error, and Claude Fable 5 and Claude Fable 5.1 do the same.

This is the field to remove before the move:

```json
"thinking": {"type": "disabled"}
```

For the three Claude Fable models, omit the `thinking` parameter entirely. If one code path serves both model families through the Claude API, send `disabled` only when the target is Claude Opus 4.8 or Claude Opus 4.7.